**Assembling the follow-up request once a tool has run**

Three messages give Claude a tool's output in a Claude API request that uses thinking. First comes the user's question, "What's the weather in Paris?" Second is everything Claude replied, with this `content`:

```json
[
  { "type": "thinking", "thinking": "", "signature": "EqMBCkYICxIM..." },
  {
    "type": "tool_use",
    "id": "toolu_01CswdEQBMshySk6Y9DFKrfq",
    "name": "get_weather",
    "input": { "location": "Paris" }
  }
]
```

Last is a user message that carries the output under the same ID:

```json
{
  "role": "user",
  "content": [
    {
      "type": "tool_result",
      "tool_use_id": "toolu_01CswdEQBMshySk6Y9DFKrfq",
      "content": "20°C, sunny"
    }
  ]
}
```

Developers who prefer not to resend thinking blocks by hand can use the tool runner, which does it automatically.